**Q: I write everything from sales decks to the error strings in our app. Does the brand-review skill in Anthropic's Marketing plugin say how those should differ in tone?**

Yes, its tone-by-channel guide covers them. Sales collateral should be confident, benefit-driven and specific, as in the sample line "Teams using our platform reduce reporting time by 40%." Support or help docs should be clear, patient and step-by-step: "If you see this error, here's how to fix it." A press release takes a formal, factual and newsworthy tone: "The company today announced the launch of..." Error messages should be empathetic, helpful and blame-free: "Something went wrong on our end. We're looking into it."